To put a fiat figure on a mismatch measured in tokens, Claude needs the token difference and a price per unit. The TRES Finance `assetBalance` query supplies both: `reconciliation` is the token gap, and `fiatValue.unitPrice` is the price, returned next to `value` and `fiatCurrency`. The same results include `calculatedBalance` and `historicalBalance`. For each row, the product `reconciliation (token gap) × fiatValue.unitPrice` is called `fiatGap` in the `tres-recon-gaps` skill of the TRES Finance plugin for Claude Code.